**Q: I typed `/plugin install typescript-lsp@claude-plugins-official` into my shell and it didn't work. Where does that command go?**

It belongs at the Claude Code prompt, not in your shell. Run `claude` in the terminal first, then enter:

```
/plugin install typescript-lsp@claude-plugins-official
```

This installs the code intelligence plugin that connects Claude Code to the TypeScript and JavaScript language server. For another language, replace `typescript-lsp` with that language's plugin, such as `pyright-lsp` for Python.

A panel opens, where you select **Install for you (user scope)**. The install is complete when `Plugin is now active.` appears. Have the language server binary installed before this step, which for TypeScript is `typescript-language-server`.